# Worked example: converting a Word file to markdown in Claude Code

**The situation.** A developer has documents in PDF and Word formats and wants Claude Code to read them and produce markdown.

**The solution.** The developer builds a custom MCP server. MCP, the Model Context Protocol, is how Claude Code connects to external services, and a custom server can add a capability that is entirely new to Claude Code. This one holds a document conversion tool, `document_path_to_markdown`, which lets Claude read PDF and Word documents and convert them to markdown. The server starts with `uv run main.py`.

**Registering the server.** With Claude Code stopped, the developer runs:

```bash
claude mcp add documents uv run main.py
```

The line breaks down as follows:

| Part | Meaning |
|---|---|
| `claude mcp add` | The command that adds an MCP server to Claude Code |
| `documents` | First argument: the server name, freely chosen |
| `uv run main.py` | Second argument: the command that starts the server |

Although four words follow `claude mcp add`, they form only two arguments. The name `documents` describes the server's purpose, and any other name would have been acceptable.

**Using the tool.** After a restart of Claude Code, the developer asks Claude to convert `mcp_docs.docx` to markdown. A connected server's tools are used automatically when the request calls for them. In this run, Claude Code called `document_path_to_markdown` on `mcp_docs.docx` and returned markdown, including a table of primitives from the document.